`claude config add` and `claude config remove` are two Claude Code configuration commands that were extended in version 0.2.37, released on April 2, 2025. After that change, each command accepted multiple values in a single invocation. The values could be separated in either of two ways, by commas or by spaces.

```
claude config add
claude config remove
```